Each of six Honeycomb observability tasks has its own skill. Leaving Beelines for OpenTelemetry falls to `beeline-migration`, and building dashboards to `create-honeycomb-board`. Querying metrics datasets belongs to `metrics-queries`, while first principles are taught by `observability-fundamentals`. GenAI/LLM applications are instrumented with `otel-genai-instrumentation`, and OpenTelemetry SDK setup is handled by `otel-instrumentation`. These are the skills listed for the Honeycomb plugin in the Claude plugin marketplace.